**Refusals for your own members in a shared Grid channel**

Moving to a channel owned by just one workspace is the advice for members of your paired Slack workspaces who get refused in an Enterprise Grid channel shared with a workspace that has no Claude organization. Such refusals can occur when a different Claude organization is paired to a workspace in the same Grid. Requests also go unserved from anyone outside your paired workspaces and from anyone whose home workspace, as listed on their Slack account, is paired to that other organization; a private notice may tell them so. Claude Tag's check of each sender's workspaces drives this.